**Between the telecom and entertainment demos in Claude for commerce, how does the treatment of fees differ?**

Both examples handle fees on the customer side and the merchant side, using fictional data, but the features are different. In telecom, the storefront shows server-authored fee disclosures, and the merchant portal has protected regulated fees. In entertainment, the storefront shows all-in fee disclosures, and the merchant portal offers fee-preserving price moves. If your concern is regulated fees, read telecom. If you want all-in disclosure for customers and price moves that preserve fees, read entertainment. Both are runnable examples in the open-source Claude for commerce blueprint.